**Q: I'm halfway through my Claude Pro month and want Max. I figure I won't pay anything extra until my usual renewal date, right?**

No, the charge comes right away. When you upgrade a web-purchased Claude Pro, Max, or Ultra plan partway through a billing cycle, the billing cycle resets and Anthropic issues a plan change invoice immediately. That invoice covers one full billing cycle of the new plan, reduced by a prorated amount for the value left in your old plan. For your move from Pro to Max, you pay one full month of Max minus the unused value of your current Pro cycle. The reduction happens once: your next renewal invoice charges the full Max price.